A language tutoring app tacks a short nudge onto the learner's newest message so that replies stay brief. It strips the nudge before saving history and adds a fresh one next turn. The stored transcript looks clean, yet conversations on Claude Haiku 5.5 keep losing their reasoning.

On Claude API models with preserved thinking, including Claude Haiku 5.5, a `thinking` block's `signature` records every message before it as sent. The nudge was part of that message. Removing or rebuilding it on the next request edits an already-sent turn and invalidates the thinking blocks that follow.

The pair diff of consecutive requests in `prefix_diff.py` reports such an edit with a line like this:

```text
messages[2] (user) content[1] (text) removed: {"text":"<reminder>Answer in one sentenc...
```

The developer should look for anything appended for one request only, including reminders, status lines and token counts. An integration that changes nothing already sent passes the check.